**Can I carry a running async call into a new thread by copying its turns?**

*I figure I can either paste the call's turns after the summary or leave the old messages in front of it. One of those must work.*

Neither does on a Claude API message thread with threshold compaction (beta). A thread begun from a `compaction` block has no record of calls in progress, so it can't take their later results, even with the call's turns added after the block. Keeping the earlier messages fails differently. When the block has a summary, the API answers that create request but never stores it as a thread, and nothing in the response warns you. Every continue request afterward gets a 404 error. Send the conversation without `thread` while the call runs.